**We maintain an MCP server with a lot of elicitation requests written before text, number and enum fields could have defaults. Did that change break them?**

It did not. SEP-1034, the Model Context Protocol proposal created on 2025-07-22 that extended default values beyond booleans, describes the change as fully backward compatible with no breaking changes. Your existing elicitation requests, meaning the on-demand prompts that ask users for information, continue to work unchanged under that design. The reason is that the new `default` field on `StringSchema`, `NumberSchema` and `EnumSchema` is optional, so a schema without it remains valid. This statement covers SEP-1034's change only. Because the SEP is preserved as a record of the design as accepted, use the current MCP specification and its changelog for anything introduced later.